**Q: I assumed every column in the claude-for-legal M&A diligence schema is a pick-from-a-list field. Is that right?**

No. The "M&A Diligence — Standard" schema in the tabular-review skill of claude-for-legal's corporate-legal plugin uses five column types, and only `classify` comes with a fixed options list. The other four types are assigned as follows:

- `verbatim` is used for counterparty, governing_law and notices.
- `date` is used for effective_date.
- `duration` is used for term, termination_notice and confidentiality_term.
- `currency` is used for liability_cap and minimum_commitments.

All remaining columns, such as change_of_control and assignment, are `classify`. A `verbatim` column looks like this:

```yaml
- id: counterparty
  label: "Counterparty"
  type: verbatim
  prompt: "Name the contracting party other than the target entity, exactly as it appears."
```